Code that checks a linked customer's status today may need changes later, because an endpoint, a parameter or a behavior it depends on can be altered before the prerelease period ends. A team planning a launch should also weigh that the software might not suit production. Both cautions follow from the status of Claude Platform OAuth, linked billing included, as a Beta Service. Two sets of terms govern it: the developer's own agreement with Anthropic (the Commercial Terms of Service are one such agreement) and the Service Specific Terms.